Fast mode in the Messages API on the Claude API covers four models at two status levels. It is available for Claude Fable 5.2, Claude Mythos 5.2 and Claude Opus 5.5, and it is in research preview for Claude Opus 5. On these models, a request with `speed: "fast"` opts in to up to 2.5x higher output tokens per second at premium pricing.